An engineer at a small robotics shop leaves a workstation running so that she can start Claude Code sessions on it through Remote Control. She wants every one of those sessions to use the same configuration, without setting each one up by hand.

Claude Code 2.1.321 added the `--settings <file>` option to `claude remote-control`. It applies the given settings file to every session that the command starts:

```bash
claude remote-control --settings <file>
```

There is one condition to plan for. If the file changes, no new session starts until `claude remote-control` is restarted. So when she edits the file on a later day and finds that new sessions will not start, the fix is to stop `claude remote-control` and run it again with the same option.